**Decision guide: which requests suit the mailprobe skill?**

The MailProbe plugin in the Claude marketplace includes a skill named mailprobe, whose description states when it should be used. The plugin's other component is the Mailprobe connection to api.mailprobe.dev. The questions below match a request against the situations that the skill's description names.

*Is the user asking whether an email address exists?* That is a named case. The description says to use the skill "when the user asks whether an email address exists or can receive mail."

*Is the question whether an address can receive mail?* The same clause covers it, alongside the question of existence.

*Does the user want a set of addresses cleaned?* The description names three kinds of collection: a mailing list, a file of contacts, and sign-up addresses. Someone who asks to have a file of contacts cleaned is making a request of this type.

In each of these cases the skill's purpose is the same, which is to verify email addresses with the MailProbe tools.

*Will the address being checked get a message?* According to the plugin's listing, it will not, because nothing is sent to the address.

*Where is MailProbe hosted?* The listing gives the EU as the hosting location.